**Q: I'm new to this and came across the Clarivate IPOne CompuMark Trademarks plugin in the Claude marketplace. What is it supposed to help with, in a nutshell?**

Its purpose is trademark lookup and checking. The marketplace listing on claude.com says that the plugin's server, named Clarivate IPOne CompuMark Trademark MCP, "helps teams search, review, and validate trademarks faster across global trademark registers." That sentence names three activities: searching for marks, reviewing them, and validating them. It also names the users, which are teams, and the scope, which is trademark registers around the world. The word "faster" is the listing's own claim about the server, and the listing attaches no figure to it.